**Can any AWS region accept any Claude model prefix?**

*I figured Bedrock reads `us.` or `au.` and forwards the call, so I could send everything to Sydney. True?*

No. On Amazon Bedrock's `bedrock-runtime` endpoint, a regional (CRIS) prefix names a geography, and the request has to arrive in an AWS region that the prefix covers. The pairs look like this:

- A `us.` model ID goes to a region such as `us-west-2`.
- An `au.` model ID goes to a region such as `ap-southeast-2`.

A client set to `ap-southeast-2` therefore pairs with `au.` IDs, and `us.anthropic.claude-opus-4-6-v1` belongs with a client set to a region like `us-west-2`. When you change the prefix, review the region setting at the same time, and confirm that your model takes that prefix.